Rosa runs a small investment club that meets monthly, and her turn to present is coming up. She uses Claude to prepare, and she wants numbers on a few listed companies that she can trace back to where they came from, because members always ask.

The Claude marketplace lists a plugin that fits her need: Fiscal.ai. Its description reads, "Source-linked public-company financial data and research through the production Fiscal.ai MCP." The phrase "source-linked" matches her concern, since the data comes tied to its sources, and the companies she follows are public ones, which is the plugin's stated scope.

To get it, Rosa visits the listing at claude.com/marketplace/plugins/fiscal-ai and selects "Add to Claude," a link that opens in a new tab.